A new postdoc joins a protein lab and wants to settle on a direction that is practical there. In Anthropic's bio-research plugin, the Parameter Fixation Strategy reference (part of the scientific-problem-selection skill) gives him two questions that help decide which project choice to hold fixed.

The first is "What can you prototype quickly?" He asks which test article he could build rapidly, which experimental conditions enable an early go/no-go decision, and what gives him the fastest feedback.

The second is "What are people around you unusually good at?" Here he lists lab expertise, core facility capabilities, collaborator strengths and his own unique skill combination.

These are two of the four strategic questions in Phase 5; the other two concern what he enjoys and his competitive advantage. All four serve the reference's core principle: "Fix one parameter; let the others float."